**Questions and answers: uncertain findings in the supplier-caused flag**

The supplier-caused flag is a handoff contract in the claude-for-manufacturing plugin. `root-cause-capa` emits it, and `supplier-quote-request` consumes it to start a search for an alternate source.

*Why must a flag that blames a supplier include evidence in the supplier's favor?*
The output of `root-cause-capa` is a set of ranked candidate causal chains, each with supporting and contradicting evidence, and never a single unqualified verdict. The contract therefore requires `evidence_against`, even when empty. If supporting evidence alone crossed the boundary, the consumer would hold a confident claim built from a ranked hypothesis, and a supplier could be accused on half the picture.

*Is an empty list the same as leaving the field out?*
No. A present but empty `evidence_against` makes `supplier-quote-request` degrade: it proceeds and states that no contradicting evidence was found. A missing field makes it block.

*Does a weak determination stop sourcing?*
It does not. When `confidence` is `low`, or `is_leading_candidate` (whether this was the top-ranked causal chain) is false, the skill degrades. It goes ahead as an exploratory alternate-source search and labels the work as exploratory, not as a response to an established supplier failure.

*Why does the contract care about starting early?*
An alternate supplier cannot just start shipping. `supplier-quote-request` notes requalification lead time as its last action on receiving a flag, and the contract names that constraint as the reason an early start is the value.